# Code review: a shell command that archives an agent on Amazon Bedrock

A teammate submitted this draft, meant to archive an agent in Claude Managed Agents on Amazon Bedrock through the beta Archive Agent endpoint:

```bash
curl https://bedrock.$AWS_REGION.amazonaws.com/v1/agents/$AGENT_ID/archive \
    --aws-sigv4 "aws:amz:$AWS_REGION:bedrock" \
    --user "$AWS_ACCESS_KEY_ID:$AWS_SECRET_ACCESS_KEY" \
    -H "x-amz-security-token: $AWS_SESSION_TOKEN"
```

**Comment 1, on the path.** The host is right, since `https://bedrock.$AWS_REGION.amazonaws.com` is the regional AWS address used in Anthropic's example. The path has lost its first segment, however. The endpoint is `/anthropic/v1/agents/{agent_id}/archive`, so the whole URL should read `https://bedrock.$AWS_REGION.amazonaws.com/anthropic/v1/agents/$AGENT_ID/archive`.

**Comment 2, on the method.** Archiving is a `POST` operation, and the draft never says so. Please add `-X POST`. There is no need to add a data option, because the call is sent without a request body.

**Comment 3, on the Anthropic headers.** The draft leaves out both of them. They are optional, so this is a suggestion, but the example request sets `anthropic-version: 2026-10-21` and `anthropic-beta: managed-agents-2026-04-01`, and I would match it.

The revised command, with the three AWS signing lines unchanged:

```bash
curl https://bedrock.$AWS_REGION.amazonaws.com/anthropic/v1/agents/$AGENT_ID/archive \
    -X POST \
    -H 'anthropic-version: 2026-10-21' \
    -H 'anthropic-beta: managed-agents-2026-04-01' \
    --aws-sigv4 "aws:amz:$AWS_REGION:bedrock" \
    --user "$AWS_ACCESS_KEY_ID:$AWS_SECRET_ACCESS_KEY" \
    -H "x-amz-security-token: $AWS_SESSION_TOKEN"
```

With these changes the command matches the example request for the endpoint line by line, and it is approved.